# Decision guide: is MCP tool search on by default in your Claude Desktop on 3P deployment?

MCP tool search loads MCP tool schemas on demand. In Claude Desktop on 3P (third-party deployments), its default depends on the provider, the base URL and the app version.

**Do you use Microsoft Foundry, or a Claude apps gateway whose policy has `code` settings?** Tool search is off by default. Claude Code's other experimental beta features are off with it, apart from the provider's Auto mode review and the per-turn control and thinking header values.

**Is a custom base URL configured on a provider other than Gateway?** The same off-by-default behavior applies, unless the URL is at the provider's own host. That means Amazon's host, including a VPC endpoint, for Amazon Bedrock and Amazon Bedrock Mantle, or Google's host, including a Private Service Connect name, for Google Cloud's Agent Platform. With those URLs, tool search and the experimental betas are on by default. Before Claude Desktop 19.56994.0, both are off by default.

**Do you use Claude API, Google Cloud's Agent Platform, Amazon Bedrock or Amazon Bedrock Mantle with no custom base URL?** From Claude Desktop 1.49585.0, tool search is on, you don't need `toolSearchEnabled`, and Claude Code's experimental betas stay on. Earlier app versions start with tool search off, and `toolSearchEnabled` turns it on.

**Do you use Claude Platform on AWS or Claude Models on Google Cloud (Anthropic managed)?** Tool search is on by default.

**Is it another LLM gateway deployment?** Most gateway deployments have tool search on in Claude Desktop 18.57950.1 or later unless `toolSearchEnabled` is `false`. Older versions need the key set to `true`.